A "Contribution," as the Claude for Legal Individual Contributor License Agreement v2.2 defines it, is any original work of authorship, including any modifications or additions to an existing work. The work must be intentionally submitted by the Contributor to Anthropic, PBC for inclusion in, or documentation of, any of the products that Anthropic owns or manages. The agreement calls those products the "Work."